`resource_links` is a key that the Claude Code CLI adds to a Python Agent SDK `TaskNotificationMessage` with status `"completed"`, when the task is an MCP tool call that the CLI moved to the background. It lists the files that the tool returned by reference. Its entries and limits are the same as those of the `resourceLinks` key on `UserMessage.tool_use_result`. The key requires Python Agent SDK 0.2.150 or later and Claude Code v2.1.257 or later, and the CLI bundled with that SDK version meets the second requirement.